**Privacy rights are not absolute**

A privacy rights request relating to Anthropic's training data, the material used to develop and train models such as Claude, can be declined. Privacy rights are not absolute, and Anthropic may refuse a request if it has a lawful reason for doing so. One example of such a reason is a public interest in the information staying available. A requester who feels the request was not adequately addressed has the right to complain to their local supervisory authority.